**I'm building a model picker for an internal tool. I planned three groups, Opus, Sonnet and Haiku. Does that cover Claude's current lineup?**

It misses two families. The current, recommended Claude models come in five families, and every one of these models has the status Active:

| Family | Versions |
|---|---|
| Claude Fable | 5.2, 5.1, 5 |
| Claude Mythos | 5.2, 5.1, 5 |
| Claude Opus | 5.6, 5.5, 5, 4.8, 4.7, 4.6 |
| Claude Sonnet | 5.6, 5.5, 5, 4.6 |
| Claude Haiku | 5.5, 4.5 |

That makes 18 models. One group needs special handling in your picker: the three Claude Mythos models are available to verified organizations only, so show them only if your organization has been verified. For the latest model information, you can query the Models API directly.